The same three ads for Lucas's language-tutoring service have run on Instagram and TikTok for months, and he thinks people have stopped noticing them. He needs fresh copy and ideas, and he wants them grounded in something better than a hunch.

In the Adspirer Social Ads plugin for Claude, made by Adspirer, the `adspirer-social-ad-creative` skill handles this. It writes and refreshes Meta and TikTok ad creative through Adspirer. Its uses are ad copy, creative concepts, fatigue analysis, which looks at whether creatives have grown tired, and proposed tests based on brand and performance evidence.

With his accounts connected, Lucas can ask Claude to check his ads for fatigue, draft new copy and concepts, and propose tests drawn from his brand and how his ads have performed.